Aisha administers Claude Code for a hardware startup. She approved Opus 5 by its ID and is surprised to find firmware engineers selecting Opus 5.5, which she never listed.

This is the default behavior of `availableModels`, the list of selectable models. A model ID entry such as `"claude-opus-5"` also permits later versions that extend it, Opus 5.5 included.

Two keys narrow it. `deniedModels` blocks a particular version:

```json
{
  "availableModels": ["claude-opus-5"],
  "deniedModels": ["claude-opus-5-5"]
}
```

Alternatively, setting `availableModelsMatch` to `"exact"` makes each model ID entry permit only the version it names, which also keeps out later releases she hasn't listed. Both keys work only in managed settings and require Claude Code v2.1.283 or later.